**Q: Can agents help with on-call incidents?**

They can help with the routine ones. Anthropic's article "How to scale agentic coding across your engineering organization" reports that SRE and DevOps teams build agents that help diagnose and address common operational issues. It says routine incidents can often be handled with less manual intervention as a result. The wording has limits: "often" and "less" manual intervention, and the article states that human oversight remains important for complex problems. Anthropic labels this use incident response assistance and counts it among four common applications of agentic coding tools, which work on multi-step tasks with broader context than code completion.